**`construct_example_block(variable_dict)`**

`construct_example_block` is a Python helper in the Claude Cookbook notebook "Generate synthetic test data for your prompt template" (August 16, 2024). It accepts a dictionary that maps template variable names to values and returns an XML-formatted example. Every variable becomes a tag around its value, all nested inside `<variables>` and `<example>`, and each tag and value is placed on a separate line.

```python
def construct_example_block(variable_dict):
    """Construct an example block from a dictionary of variables."""
    output = "<example>\n<variables>\n"
    for k, v in variable_dict.items():
        output += f"<{k}>\n{v}\n</{k}>\n"
    output = output.strip()
    output += "\n</variables>\n</example>"
    return output
```